**Finding the pitch deck after a configuration change**

Lucas, a sales lead, built a slide deck in Claude Desktop before his company changed its third-party (3P) configuration. His chats were carried over weeks ago, but the deck is nowhere, and he is about to rebuild it.

The automatic copy of earlier third-party sessions brings designs and slide decks you made, starting with Claude Desktop 7.37095.0. They show up under **Artifacts**, but only if the administrator has turned on Design and Slides.

The copy already ran on Lucas's computer, which doesn't rule out his deck. The first time the app starts on 7.37095.0 or later, it brings the designs and decks, as long as the automatic copy is still on. He should update, start the app, and look under **Artifacts**. If the deck is missing, he can ask his administrator whether both the automatic copy and Design and Slides are on.